**Q: What exactly does a self-hosted Claude Code runner copy from the host's `.claude.json` into sessions? And can I stop it from passing along the host's MCP servers?**

From that file it takes only the `mcpServers` key. The runner snapshots host config once when it starts, reading `.claude.json`, which sits beside `~/.claude/` and not inside it. That one key is seeded into each session's isolated config, while account state and project history are left behind.

To change the source, set `SELF_HOSTED_RUNNER_HOST_CONFIG_DIR`; the runner then looks for `.claude.json` in that directory. Point it at an empty directory and no MCP servers get seeded from the host. Self-hosted environments, where your own runner executes cloud sessions, are in public beta on Team and Enterprise plans.